# Lab exercise: paired prompts that expose Claude Fable 5.2 behaviors

Some differences in Claude Fable 5.2 need no code change to appear. They concern thinking, task completion, code ownership, user-facing updates, subagent delegation, and style rules, and all deserve a check when prompts come over from earlier models. This lab probes three of them by varying one thing at a time.

**Probe A: wording against effort.** Add "answer directly without deliberating" to a prompt with an easy question. Run it on Claude Fable 5.1 and on Claude Fable 5.2 at `medium` and `high` effort, the parameter that controls thinking depth. Claude Fable 5.1 usually complies with the line. In Anthropic's testing, it did not stop Claude Fable 5.2 from thinking at `medium` and above, and at `high` and above that model thinks before almost every reply. Repeat at `low` and record time and cost, since a lower effort level is the remedy for easy turns that are slow or expensive.

**Probe B: ownership.** Give Claude Fable 5.2 a small coding task in a file that has an unrelated bug nearby. Run one prompt that omits ownership and one that says who owns the code. With ownership unstated, Anthropic's testing on small coding tasks found that the model tended to extend the existing structure and to report such problems without repairing them. Compare the two diffs.

**Probe C: style.** Request the same explanation twice, once under a hard cap on sentence length. Claude Fable 5.2 follows style rules closely, so inspect the capped version for choppy prose.